Even experienced technical founders once faced steep learning curves when they integrated the tools, platforms and systems that an idea needed in order to come to life. The claim that AI has eradicated those curves, and that its effect above all has been to level the playing field around who can start a company or build a product, is made by Anthropic in "The Founder's Playbook: Building an AI-Native Startup."